Teams on Claude Platform on AWS sign Terraform in with their AWS credentials, and Claude API credentials play no part. They should also expect fewer resources from the beta Anthropic provider than the Claude API offers, and should drop `organization_id` and `profile`, both of which get refused. What the block does need is a region, an account and a workspace, each taken below from a declared variable:

```hcl
provider "anthropic" {
  aws_account_id = var.account
  aws_region     = var.region
  workspace_id   = var.workspace
  platform       = "aws"
}
```

The setting that selects this behavior is `platform = "aws"`.